The person who connected a Slack workspace to Claude Tag gets a direct message from Claude roughly weekly, proposing public channels where Claude could be added. Someone who no longer wants these messages can end them from within the conversation: open any of the messages, not necessarily the latest, and choose **Stop these suggestions**.